The first `User` turn is the recommended place for the bulk of the prompt content when building a customer support agent on Claude Opus 5.6 or another Claude model, because Claude works best that way. Role prompting, which gives Claude a role to play, is the only exception and belongs in the system prompt. In a car insurance chatbot, the definition of the assistant's role goes in the system prompt, and material such as company background and product details goes in the first `User` turn.